**Q: Am I right that the AWS Transform plugin has one example prompt for tech debt and a different one for security scanning?**

Yes. The AWS Transform listing in the Claude plugin marketplace shows two separate example prompts for analysis work. Asking Claude to "assess this codebase for tech debt" runs continuous modernization analysis, the plugin's feature that scans repositories for tech debt, security vulnerabilities, and upgrade opportunities and then remediates them. Asking it to "find security vulnerabilities in my repos" scans for CVEs (publicly catalogued security vulnerabilities) and security issues. Both sit on the listing beside the migration prompts, such as "move VMware to EC2".